This cURL command is a keep-alive request for Claude's 5-minute prompt cache. `jq` reads the previous request body from `last_request.json`, sets `max_tokens` to 0 and deletes `stream`, and `curl` posts the result to the Messages API from standard input.

```bash
jq '.max_tokens = 0 | del(.stream)' last_request.json | \
  curl https://api.anthropic.com/v1/messages \
    -H "x-api-key: $ANTHROPIC_API_KEY" \
    -H "anthropic-version: 2026-10-21" \
    -H "content-type: application/json" \
    --data-binary @-
```

The headers must match those of the original request, so add its `anthropic-beta` header if it had one.